New hires arrive at a logistics company every week, and Tomás, its systems administrator, wants them to show up in Claude straight from the Microsoft directory once he assigns them there.

SCIM provisioning is the feature for this: Microsoft Entra ID provisions the assigned people and groups into Claude. It has two conditions. On the Microsoft side, it needs an Entra ID P1 or P2 license. On the Claude side, it is available only on Enterprise plans and eligible Console organizations.

Tomás confirms that his company has an Enterprise plan and a P1 license, so he can configure SCIM under Provisioning in the Claude application in Entra. Had the company been on a Team plan, he would skip the SCIM step of the single sign-on setup and could use JIT provisioning instead, described in the article "Set up JIT or SCIM provisioning".